Hard transformations and the adversarial reviews that verify correctness should stay with more intelligent models, according to Anthropic's September 2026 guide to AI-driven code modernization. Mechanical, high-volume work is treated differently when the certificate (the project's conditions for a correct change) checks it fully. For that work, the guide suggests that teams consider models balancing cost and capability, and the example it names is Sonnet.